During a long planning run, a wedding-venue agent checks availability calendars through tools again and again, and the stale calendar dumps pile up in the conversation. Its developer wants those old outputs gone, without summarizing the whole exchange. Server-side compaction, which summarizes earlier conversation on the server (beta, for Claude 4.6 and later models and Claude Mythos Preview), is the primary tool for long conversations, but this need is narrower. Context editing on the Claude API serves such specialized cases with two additional strategies. Tool result clearing removes old tool results in agentic workflows, and it matches the calendar problem directly. Thinking block clearing manages the thinking blocks left from earlier turns, which would matter if the agent ran with thinking on a model that keeps previous thinking blocks in context.